**How a retrieved chunk counts as correct in the Claude Cookbook RAG guide**

A retrieved chunk is a hit when its link appears among the ground-truth links for the question. The Claude Cookbook guide on retrieval augmented generation (RAG) matches by link in this way, building `correct_links = set(item["correct_chunks"])` and counting the overlap with `len(set(retrieved_links) & correct_links)`. Each chunk's link is taken from its metadata, preferring `chunk_link`, falling back to `url`, and ending at an empty string. The Python function that performs this matching is `evaluate_retrieval`, and its lookup for each chunk is:

```python
chunk["metadata"].get("chunk_link", chunk["metadata"].get("url", ""))
```